**Q: We keep our MCP servers in a config file instead of in code. It worked until a teammate set `settingSources` in our Claude Agent SDK call, and now the servers are gone. What happened?**

The likely cause is that `"project"` is missing from that list. The Claude Agent SDK picks up `.mcp.json` only when the `project` setting source is enabled. Default `query()` options enable it, which is why things worked before. Once you set `settingSources` explicitly, you have to include `"project"` for the file to load.

The file belongs at your project root and holds a top-level `mcpServers` object listing your Model Context Protocol (MCP) servers:

```json
{
  "mcpServers": {
    "filesystem": {
      "command": "npx",
      "args": ["-y", "@modelcontextprotocol/server-filesystem", "/Users/me/projects"]
    }
  }
}
```

Replace `/Users/me/projects` with a directory on your machine.